At a small architecture studio, the office administrator, Tomás, keeps a list of every add-on that staff ask to use. A colleague has requested one that looks through the studio's Linear and Notion, and Tomás has two blanks to fill in on his list: who built it, and whether it carries any mark from Anthropic.

The add-on is Exporter.dev, a plugin in the Claude marketplace, and its listing answers both questions. The maker line reads "Made by system operator", so system operator goes in the first blank. The listing also shows the label "Anthropic verified", which fills the second.

Tomás can check both details on the Exporter.dev page at https://claude.com/marketplace/plugins/exporter-dev. The same page states the plugin's purpose: "Search and read your Linear and Notion, and see what changed."